**`subscriptions/listen`**

`subscriptions/listen` delivers server-to-client change notifications in the Model Context Protocol (MCP). It works as a single long-lived POST-response stream and carries the change notifications that the client has opted in to. Specification revision 2026-07-28 introduced it through SEP-2575 as the replacement for three earlier mechanisms: the HTTP GET endpoint, the `resources/subscribe` method and the `resources/unsubscribe` method.